After adding a Mac automation plugin to Claude, a high school music teacher sits in front of an empty chat and isn't sure what to request first.

The plugin is Control your Mac, from the Claude marketplace, and its listing offers a starting point: "Try asking Claude to do things on your Mac, like controlling applications or changing system settings." That gives the teacher two kinds of request to try. One is asking Claude to control an application on the Mac, and the other is asking Claude to change a system setting.

Both fit what the plugin does. Control your Mac executes AppleScript commands using `osascript`, its one tool, to automate tasks on macOS systems. The teacher picks an application or a setting and asks Claude to do the task.